**Why Smartsheet chose Claude: the problem, the test and the controls**

Smartsheet is a work management platform used by more than 120,000 organizations, including over 85% of the Fortune 500. In early 2026 it deployed Claude on three surfaces: a conversational AI layer for customers, Claude Code for the engineering team, and Claude Enterprise for every employee.

The company's reasoning started with a diagnosis. Drew Garner, SVP of AI & Data Platform at Smartsheet, said that most companies misread AI adoption: "they think it's a tools problem. It's not. It's a knowledge problem." Smartsheet's engineers faced a version of this themselves. Their existing AI coding tools stopped at line-level code completion, and their data was fragmented across Snowflake, service databases and internal APIs. Garner argued that a team has to change its culture to accept the tool writing code, and then teach the tool the team's patterns so that it improves at the team and organization level.

Model choice at Smartsheet is made separately for each use case. For the customer-facing surfaces, the team tested multiple providers and found Claude's output quality strongest for the conversational, action-oriented work that the product required. Claude Sonnet powers both the new AI features inside Smartsheet and the Smartsheet MCP Connector, which lets users manage Smartsheet work from a Claude conversation.

Performance was only part of the company-wide decision. Ravi Soin, Chief Information & Security Officer, said the question was also "whether we could govern it the way we govern everything else." Smartsheet routes Claude through Amazon Bedrock. According to Soin, this meant that Claude inherited the company's existing controls, namely auditability, data residency and access policy as code, and that made the rollout something Smartsheet could stand behind.